Troubleshooting a 400 from a memory store call in Claude Managed Agents (beta) can begin with a search of the code for a manually added beta header. One cause of that error is a request carrying both `managed-agents-2026-04-01` and `agent-memory-2026-07-22`. This happens even when the code names only the first one, because the Anthropic SDK contributes the second automatically on `client.beta.memory_stores.*` calls. Removing the hand-added `managed-agents-2026-04-01` leaves only the header that the memory store endpoint expects.